**`docker compose logs` checks after a Files API restart**

`docker compose logs` confirms that a restarted Docker Compose stack of self-hosted Claude Managed Agents is ready for the preview Files API. Run it against both services:

```bash
docker compose logs cma-server | grep 'file store'
docker compose logs sandbox
```

The first command should report `the file store works: the server wrote, read and deleted an object`. The second should include `sessions get their files under /mnt/session`. Start clients only after both results appear.